**`CircuitBreaker` class**

`CircuitBreaker`, from the Zoom plugin's distributed meeting fallback reference, blocks calls for a while after repeated failures. Its defaults are a `threshold` of 5 and a `coolDownMs` of 15,000 ms. `recordFailure()` adds one to the count and, at the threshold, sets `openUntil` to now plus the cool-down. `canCall()` is true only once `openUntil` has passed, and `recordSuccess()` resets the count to 0.

```ts
export class CircuitBreaker {
  private failures = 0;
  private openUntil = 0;

  constructor(private threshold = 5, private coolDownMs = 15_000) {}

  canCall() {
    return Date.now() > this.openUntil;
  }

  recordSuccess() {
    this.failures = 0;
  }

  recordFailure() {
    this.failures += 1;
    if (this.failures >= this.threshold) {
      this.openUntil = Date.now() + this.coolDownMs;
    }
  }
}
```